With a short gap between meetings, the developer of a solar-installer CRM wants to see whether Claude can hand back a real slide file rather than an outline.

The Agent Skills API quickstart fits that gap: it teaches document creation with the Claude API in under 10 minutes by building a PowerPoint presentation. After listing the available Skills, it covers enabling Skills, making a request and accessing the generated file. In the Python SDK, with `client` already set up, the request is:

```python
response = client.messages.create(
    model="claude-opus-5-6",
    max_tokens=16000,
    container={
        "skills": [{"type": "anthropic", "skill_id": "pptx", "version": "latest"}]
    },
    messages=[
        {
            "role": "user",
            "content": "Create a presentation about renewable energy with 5 slides",
        }
    ],
    tools=[{"type": "code_execution_20260521", "name": "code_execution"}],
)
```

`container.skills` names the Skills that Claude can use. Code execution is required for Skills, so the model must support that tool. Downloading the created file is the next step.